Priya keeps a spreadsheet of protocol decisions for her integrations team. A colleague mentioned "the change that split parameters out of the method types" in the Model Context Protocol (MCP), and she needs a precise citation for the row: who proposed it, when, and whether it was accepted.

The proposal she is looking for is SEP-1319, titled "Decouple Request Payload from RPC Methods Definition". It is a Standards Track proposal for MCP, and its author is @kurtisvg. The creation date is 2025-08-08, the sponsor field reads "None", and the pull request is #1319 in the modelcontextprotocol/modelcontextprotocol repository on GitHub. Its status is Final, so Priya can mark the design as accepted. In the same row she should note that a Final SEP is kept as a historical record, and that the current MCP specification and its changelog carry the authoritative requirements.